**Conventional Commits in anthropic-sdk-ruby**

Conventional Commits drive release-please and the changelog in the anthropic-sdk-ruby repository. The types listed in its CLAUDE.md are `feat(scope):`, `fix(scope):`, `chore` and `docs`, while `test` and `ci` are hidden. A `!` or a `BREAKING CHANGE:` footer cuts a major version. That is rare and a maintainer call, so contributors describe the compatibility impact in the PR instead.